An engineering manager assumes that AI saves her team time only when it writes code, and she is deciding whether to try it for tests, reviews and documentation too. Survey results in Anthropic's The 2026 State of AI Agents Report point to a wider effect. Organizations reported that AI agents freed up more time across the entire development lifecycle. Planning and ideation came in at 58%. Code generation, documentation, testing and review each came in at 59%. The stages sit within one percentage point of each other, so code generation did not stand apart from the rest. These are self-reported results from the late-2025 survey that Anthropic ran with Material, which covered over 500 technical leaders in the United States.